A freelance backend developer, Luis, points his terminal assistant at a client's Amazon Bedrock setup in the morning and at a custom endpoint in the afternoon. He keeps a shell alias as a reminder to find and disable automatic error reports whenever he switches.

The alias isn't needed. The Claude Code CLI turns error reporting off whenever its model requests go to any endpoint other than Anthropic's first-party API. Amazon Bedrock is one example, and a custom `ANTHROPIC_BASE_URL` is another. The deciding factor is the destination of the model requests, so Luis sets nothing extra in either setup. This automatic rule doesn't cover sessions whose requests go to Anthropic's first-party API. It also concerns error reporting only. Other traffic, such as version checks and WebFetch hostname checks, is controlled by different settings.